**How `maxEffort` reaches Claude Code's own settings**

In Claude Desktop on third-party (3P), `maxEffort` on a model's `inferenceModels` entry is the highest effort level, or amount of thinking per response, offered for that model. Its reach goes beyond the **Effort** control in the model picker. During Code sessions the same cap also limits the effort settings that belong to Claude Code itself, such as a `CLAUDE_CODE_EFFORT_LEVEL` environment variable or the `/effort` command.